**We deleted a SharePoint file and removed the employee's access. Does the copy Claude saved go away too?**

It doesn't. A copy that Claude saves through the Microsoft 365 connector lives outside Microsoft 365, in the cloud environment or on the computer where Claude is running. Deleting the original, removing someone's access, or changing a data loss prevention (DLP) or retention policy in Microsoft 365 leaves the copy unchanged.

If your organization uses inference hooks, a hook sees the saved file's name and path but not its contents. It can then see text that Claude reads from the file. Saving copies is rolling out gradually and isn't available to every organization.